**Q: I've set up a few hookify rules. Does the plugin have a way to switch them on and off without opening each file myself?**

Yes. The hookify plugin, in Anthropic's GitHub repository anthropics/claude-plugins-official, includes a configure command for this purpose. It is defined in `plugins/hookify/commands/configure.md`, and its description reads "Enable or disable hookify rules interactively". Hookify rules are lightweight markdown files with YAML frontmatter that define patterns to watch for and messages to show when a pattern matches. The configure command works on rules that already exist: it presents them through an interactive interface, and you pick the ones whose state should change. New rules come from the main `/hookify` command instead.